Orders pour into a pizzeria's phone assistant at lunch and dinner, then trickle to one call every half hour in between. Afternoon callers hear a longer pause before the first answer. The developer considers a timer that reloads the long menu prompt all day.

In Claude API prompt caching, a stored prefix expires after its TTL (time to live), 5 minutes by default. A scheduled re-warm, a repeated `max_tokens: 0` request, is needed only when traffic has gaps longer than the TTL. During the rushes, real requests arrive more often than every 5 minutes and keep the cache warm themselves, so no interval re-warm belongs there.

For bursty traffic with long idle gaps, there are two options: re-warm just under the TTL, or switch to `ttl: "1h"` and re-warm less often. Each re-warm is a separate request, and cache writes are charged.